The SDK span, produced by the Anthropic SDK for a Claude API call, is the middle layer when API spans are connected to your own OpenTelemetry traces. Above it sits your span and below it sits the API span. The connection is made by calling the SDK from inside one of your own spans. This Python example assumes a tracer provider was registered beforehand.

```python
from anthropic import Anthropic
from opentelemetry import trace

client = Anthropic()
tracer = trace.get_tracer("my-service")

with tracer.start_as_current_span("answer_question"):
    client.messages.create(
        model="claude-opus-5-6",
        max_tokens=1024,
        messages=[{"role": "user", "content": "Hello, Claude"}],
    )
```